**Cache hit multiplier per Claude model? Need it for a lookup table.**

There is no single figure. A prompt cache hit, meaning a request that reads previously stored content, is priced as a multiple of the model's base input price in three tiers:

| Multiplier | Models |
| --- | --- |
| 0.025x | Claude Fable 5.2, Mythos 5.2, Fable 5.1, Mythos 5.1 |
| 0.05x | Claude Opus 5.6, Opus 5.5, Sonnet 5.6, Sonnet 5.5 |
| 0.1x | All other models |

Key the table on the exact version, not the family name. Claude Fable 5, Opus 5 and Sonnet 5 all fall under "all other models" at 0.1x, even though later versions in the same families get a lower multiplier.